**`DefaultAzureCredential` in place of a custom Entra call**

`DefaultAzureCredential` belongs to the Azure Identity client library and can obtain the Microsoft Entra token for an Azure Kubernetes Service (AKS) pod that calls the Claude API. Request the scope `api://<APP_ID>/.default`, where `<APP_ID>` is the client ID of the app registration representing the Claude API audience. The library reads `AZURE_FEDERATED_TOKEN_FILE`, `AZURE_CLIENT_ID` and `AZURE_TENANT_ID` and carries out the Entra exchange itself. Its token is then supplied to the Anthropic SDK's `identity_token_provider` (the Python name). This option suits workloads that already use the Azure Identity library.